**Q: How is a Clinical Trial Forecast run organized? I'm wary of any setup where one agent writes an analysis and then grades it too.**

The Clinical Trial Forecast skill, from Anthropic's life-sciences repository, splits its work into five phases that run in this order: Registry, Trial cards, Research, Model and Report. Each step is handled by a separate sub-agent, meaning a helper agent that takes on one piece of the work. The README states the purpose of that arrangement directly: "Separate sub-agents do each step, so no agent checks its own work." For instance, the numbers on a trial card are checked by a second agent, and the simulation built in the Model phase is reviewed by a critic.